**If full desktop access feels like too much**

Feeling uneasy about letting Claude reorganize an entire desktop doesn't rule out trying it. You can limit the first attempt to one area, such as Downloads or Documents, watch how the sorting goes, and widen the access later. You make this choice in Claude Desktop: when you start the task and are prompted for access, grant that one folder rather than the whole desktop.